**`pane:close` and the `Pane` context in Claude Code**

`Pane` is the Claude Code keybinding context that is active when a pane drawn by a mod has keyboard focus. A context is the part of the interface where a set of key bindings applies. The `pane:*` actions that scroll, resize and close a pane all belong to `Pane`. One of them reaches further: `pane:close`, bound to the chord Ctrl+X X by default, also applies in the `PaneField` context, which is active when an input field or select inside the pane has focus. Pressing Ctrl+X and then X therefore closes the pane even while one of its fields is focused.